An auction-house cataloguing tool was built and tried out entirely on Claude Opus, where its short instructions for writing lot descriptions worked well. Now the developer plans to send routine lots to Claude Haiku and wonders whether the same file can ship untouched.

It needs testing first. An Agent Skill on Claude Platform, the instruction package built around `SKILL.md`, acts as an addition to a model, so how effective it is depends on the model underneath. Instructions that work perfectly for Opus might need more detail for Haiku. The rule is to test a Skill with all the models it will be used with, which here means running sample lots through both. Because the cataloguing Skill will serve more than one model, the developer should aim for wording that works well with each of them.